Enabling the web fetch tool calls for one of two conditions on Claude Platform: a trusted environment, or data that is not sensitive. The tool retrieves webpages and PDFs for Claude, and switching it on where Claude processes untrusted input alongside sensitive data poses data exfiltration risks. Built-in URL restrictions lower that risk but leave some behind. When exfiltration is a concern, disabling web fetch entirely is one of the options to consider.